The PKCE (Proof Key for Code Exchange) guide in the partner-built Zoom plugin of anthropics/knowledge-work-plugins explains why public OAuth clients cannot keep secrets. It labels this pattern in mobile or single-page app (SPA) code as insecure:

```javascript
const CLIENT_SECRET = "abc123"; // Anyone can decompile/inspect and find this!
```

The guide then lists three steps open to an attacker: extract `CLIENT_SECRET` from the app, intercept the authorization code, and exchange that code for tokens using the stolen secret.